**Q: I set up `/loop` in my terminal yesterday. That's the same thing as a routine, right? It runs in Anthropic's cloud?**

No, they are separate Claude Code features. `/loop` and in-session scheduling schedule local tasks within an open CLI session, and that work runs on your own machine. What you know as a routine is now called a cloud scheduled task. It runs in the cloud, either on Anthropic-managed infrastructure or on your organization's self-hosted environment when routed there. To create one, use `/schedule` in the CLI or go to claude.ai/code/routines. Cloud scheduled tasks in Claude Code are in research preview, so their behavior, limits, and API surface may change. They are available on Pro, Max, Ultra, Team, and Enterprise plans.